Help desk technician Amara has a ticket about a company plugin that only partly works, with "Some plugin files couldn’t load" on the user's screen. She suspects that some files are stored outside normal git, but she has no clone of the repository.

A browser is enough. Claude Desktop on 3P installs a placeholder for any marketplace plugin file kept in Git Large File Storage (LFS), so the question is whether the repository uses LFS. On the git host's website, Amara opens the branch or commit that her organization uses for the plugin marketplace. She then reads the `.gitattributes` files, looking for this text:

```
filter=lfs
```

Finding it shows that the repository stores files in LFS. The repair belongs to the repository's owner, so Amara passes along which `.gitattributes` files contain those lines.